The `delete` method on `$client->beta->sessions` takes one argument, the session ID, and deletes that Managed Agents session. It is a beta method in the Claude PHP SDK. It should not be confused with `$client->beta->sessions->resources->delete()`, which only detaches a resource from a session, or with `$client->beta->environments->delete()`, which targets an environment.

```php
$client->beta->sessions->delete($session->id);
```